**Questions before rolling out single sign-on for self-hosted Claude Managed Agents**

Single sign-on lets callers reach a self-hosted Claude Managed Agents server with tokens from an OpenID Connect (OIDC) identity provider. An issuer entry under `auth.issuers` in the settings file holds the configuration, and its `roles` list maps groups to `admin`, `developer`, or `user`.

*How do we tell a bad token from a missing role?* The status code separates them. A token that fails a check gets `401`, and the log line containing `oidc token` gives the reason. A token whose groups match nothing in `roles` gets `403`, logged with `token holds no role`.

*Can a caller who has a role still see `403`?* Yes. If the server forwards session metadata to other services in request headers or agent tokens, a `user` who sets a forwarded key is refused with `403`. A `developer` can put any value there. Because downstream services might depend on the values, `developer` is for trusted people and `user` is for the rest.

*May we grant `admin` with a pattern like `"ops-*"`?* Use exact group names for `admin`. Administrators can start sessions using anyone's vault, so the group must be trusted with the MCP tokens of all users.

*Why does one Microsoft Entra ID user appear as several creators?* Entra ID issues a separate `sub` per client application. Add `subject_claim: oid` to the issuer entry.

*We replaced the built-in roles with our own authorization service. Does `roles` still filter callers?* It does not, because the server ignores `roles` in that setup. With a provider that shares one issuer URL among customers, such as Google or GitHub Actions, your service is responsible for turning outsiders away.